**What approvals should I expect for designs and decks in a Code session, Manual mode, Claude Desktop on 3P?**

In Claude Desktop on third-party (3P) 20.3155.0 or later, Claude asks before it creates a design or deck in a Code session and before it saves files to one. Once it has saved a design or deck in the session, it can make small changes to it without asking. Scheduled runs in Code have the same approvals.

You can choose **Always allow** on the create and save approvals. **Always allow** for saves then also covers files from the session's folders. Claude still asks before some changes, such as uploading an image or a font.